Retail words like stock, restock and pause do not obviously fit a concert hall, and an integration engineer wants to see how someone has translated them. `MockTicketingMerchant` in `api/mock_merchant.py`, part of the entertainment example in the anthropics/commerce-agents repository, does that translation. It is the example's `MerchantBackend`, the seller-side mock backend, and it is built over the same ticketing engine the storefront uses. Stock is the open count of seats. A restock releases held seats, through `add_capacity`. A price move keeps the fee lines fixed, so the fees stay as they were when a tier's price changes. Pausing a tier is the case with no translation: the attempt raises `ChangeNotApplicable`, which the engineer should expect if he tries that operation against this backend.